An analyst at a wholesale bakery flips between date ranges in an orders panel shown inside the chat. The developer who built it wants Claude to know which range is on screen, but a new chat bubble for every filter change would clutter the conversation.

For MCP app widgets using `@modelcontextprotocol/ext-apps`, the method is `app.updateModelContext({ content })`. The messaging reference in Anthropic's `build-mcp-app` skill describes it as updating Claude's context silently, with no visible message. It is meant for state that informs but doesn't warrant a chat bubble.

```js
app.updateModelContext({
  content: [{ type: "text", text: "Currently viewing: orders from last 30 days" }],
});
```

It differs from `app.sendMessage`, which puts a visible message in the conversation for Claude to respond to. The developer calls `updateModelContext` when the filter changes and keeps `sendMessage` for actions that should become conversation turns.